**`webinarRegistrantStatus` and the registration question operations**

`webinarRegistrantStatus` is the Zoom Meetings API operation that updates a webinar registrant's status, and it uses PUT. Two neighboring operations deal with registration questions: `webinarRegistrantsQuestionsGet` lists them and `webinarRegistrantQuestionUpdate` updates them with PATCH. All three live under the webinar's `registrants` path, according to the endpoint inventory of the Zoom plugin in Anthropic's knowledge-work-plugins repository.

```
PUT   /webinars/{webinarId}/registrants/status     webinarRegistrantStatus
GET   /webinars/{webinarId}/registrants/questions  webinarRegistrantsQuestionsGet
PATCH /webinars/{webinarId}/registrants/questions  webinarRegistrantQuestionUpdate
```